Consider a job that starts with work in an Excel spreadsheet and ends with a PowerPoint deck. A multistep task like this can draw on more than one packaged capability, combined for the purpose. Consider too an agent that knows general things but needs the habits of one field; tailoring Claude's capabilities to that domain makes it a specialist. Both composition and specialization are benefits of Agent Skills, the modular packages of instructions and resources that extend Claude.